**Two live debates that seem to have stopped**

Wei builds a Model Context Protocol (MCP) server where some tools should need more permission than others. He had been following two Discord channels on narrower access, and both have gone silent and locked.

The topics are still alive within the MCP Authorization Interest Group. `#auth-wg-tool-scopes` and `#auth-wg-fine-grained-authz` were both active when the channels were consolidated, and both are now archived read-only. The first covered per-tool scope advertisement, step-up authorization and client-side scope accumulation, and it continues as a thread in `#auth-ig`. The second covered Rich Authorization Requests (RFC 9396), structured denials and remediation hints, and it continues in the `#auth-ig` thread for SEP-2643 / fine-grained authorization. Wei takes his per-tool question to the tool scopes thread and follows denials and remediation hints in the SEP-2643 one.